Lars installed an add-on for Claude Code and now sees `hooks module did not load`. He has been working through the usual install checks, such as retyping the command and confirming the catalog name, and none of them seems related to that wording.

The message itself identifies what he is dealing with. In Claude Code, `hooks module not loaded` or `hooks module did not load` means that the plugin involved is a mod. Either wording points to the same conclusion. Claude Code treats a mod that doesn't load as its own troubleshooting case, separate from the general plugin and marketplace errors about where `/plugin` runs, adding a marketplace (a catalog of plugins), or installing. Lars stops rechecking the install line and turns to the troubleshooting steps for a mod that doesn't load.